The "no commentary" instruction is a system prompt addition that tells a Claude API agent to write no text outside its tool calls. The Claude Cookbook's latency optimization eval, published November 2, 2026, tested it on an insurance desk agent running Opus 5.5 at medium effort. Median task latency (p50) went from 6.2s to 6.0s, and 90th-percentile latency (p90) went from 11.8s to 12.0s. Neither change was significant. The instruction had little to remove, since Opus 5.5 wrote the same amount on its way to the answer with or without it.